`anthropic.advisor` labels a short-lived thread in Claude Managed Agents (beta). The platform spawns one for each consultation of the advisor, the model that the primary thread asks for strategic guidance, and the thread terminates itself once the consultation is done. Enabling an advisor also reserves the name. From then on, listing an agent literally called `anthropic.advisor` is rejected with a 400.